**Q: I turn on `compaction_control` for every agent I build with Anthropic's Python SDK, just to be safe. Any downside?**

Yes, for short jobs. The `compaction_control` parameter enables SDK-based context compaction, which replaces the conversation history with a model-written summary once token usage passes a threshold. The Claude Cookbook tutorial of November 24, 2025 advises against it when a task completes within 50k-100k tokens, because compaction then adds unnecessary overhead. A task of that size fits inside the typical 200k token context limit, so it can finish with its full history intact. Reserve the feature for long-running work, such as a long queue of support tickets. If you use Opus 4.6, the same tutorial recommends server-side compaction over this SDK-based version.